A hotel chain's regional office charts how often its staff sign in to Claude. The sync script uses a Compliance API key restricted to one organization, and it quits whenever a page of the Activity Feed comes back shorter than requested. The chart now has gaps.

The stopping rule is the bug. An Activity Feed page can hold fewer than `limit` activities, so the script must keep paging until `has_more` is `false`.

The sign-in data comes from a December 8, 2026 change. Compliance API keys restricted to one organization began returning more of the Activity Feed: sign-ins, sign-outs, and changes to the parent organization's security settings. The change reached parent organizations gradually, so not every restricted key saw these activities at once. Keys for the parent organization returned the same activities as before.